Mireille builds internal tools for a finance department. She wants an assistant that finds which engineers overspent on travel, and she assumes she must hard-code the order herself: fetch the staff list, then look up each person's spending.

Traditional tool calling on the Claude API lets the model choose that order. Claude requests a tool, the application runs it and returns the result, and Claude picks the next step. The Claude Cookbook's Programmatic Tool Calling (PTC) tutorial, published November 24, 2025, recorded this in a Python baseline agent without PTC on `claude-sonnet-4-6`. The first API response called `get_team_members` with `{"department": "engineering"}`. The second requested Q3 expenses for all eight engineering team members at once through `get_expenses`.

The agent used a beta header, with `tools` holding the tool definitions and `messages` the conversation:

```python
response = client.beta.messages.create(
    model="claude-sonnet-4-6",
    max_tokens=4000,
    tools=tools,
    messages=messages,
    betas=["advanced-tool-use-2025-11-20"],
)
```